The team behind a language-tutoring app is defining a data type for a reply from the Compliance API: the proof that their current Access Transparency log extends an older signed snapshot. They need to know which fields to parse.

That reply comes from `GET /v1/compliance/transparency_log/consistency`, part of the transparency log, which is in beta for eligible Access Transparency customers. It has three fields:

- `type` is a string whose value is always `transparency_log_consistency_proof`.
- `hashes` is an array of base64 strings holding the proof hashes, arranged in RFC 9162 order.
- `checkpoint` is a string containing the latest signed checkpoint, the log's signed commitment to all entries so far.

No separate field reports the tree size. The parser reads it from `checkpoint`, which is also the checkpoint the proof extends to. Response shapes can change during the beta.